Staff in one branch of a travel agency insist that the booking application runs worse for them than for everyone else. The network planner, who decides where next year's upgrade money goes, wants measurements that set the offices side by side before she agrees.

Her agency uses ZDX, the digital experience product in the Zscaler platform. The Zscaler plugin for Claude includes the `zdx-compare-location-experience` skill, which uses ZDX data to compare digital experience across locations, departments, and geolocations. It identifies which offices or regions have the best and worst experience for specific applications, which is the ranking she needs for the booking tool. A slash command in the same plugin compares digital experience across locations, departments, or geolocations using ZDX:

```
/compare-locations
```